**Anything to prepare on disk before launching a self-hosted worker for Claude Managed Agents?**

Yes, the working directory. It has to exist before the worker starts. The sample workers use `/workspace`, so on a new host you create that directory and give write access to the user the worker runs as.

Macs are the exception to the path. The macOS root volume is read-only, which means `mkdir` can't create `/workspace`. Create `~/workspace` there instead. Then pass the worker the full path printed by this command, since the SDK doesn't expand `~`:

```bash
echo ~/workspace
```

Self-hosted workers are a beta feature of Managed Agents on the Claude API and Claude Platform on AWS.